# How to prepare a machine for a Rust MCP server

The Model Context Protocol (MCP) lets a server offer tools, which are functions an LLM can call with user approval, to a host such as Claude for Desktop. These steps prepare the Rust version of the MCP weather server tutorial (revision 2026-07-28), which builds a server with two tools, `get_alerts` and `get_forecast`.

**1. Check your background.** The tutorial expects that you already know the Rust programming language, async/await in Rust, and LLMs like Claude.

**2. Install Rust if it is missing.** On macOS or Linux, run:

```bash
curl --proto '=https' --tlsv1.2 -sSf https://sh.rustup.rs | sh
```

Windows users download `rustup-init.exe` from https://rustup.rs/ and run it. Cargo arrives with the Rust installation, so it needs no separate step.

**3. Verify the toolchain.**

```bash
rustc --version
cargo --version
```

Read the version that `rustc` reports. It must be 1.88 or higher, because that is the minimum version declared by `rmcp`, the crate that provides the MCP SDK for Rust. An existing installation older than 1.88 does not meet the requirement.

**4. Create the project.** These two commands are identical on macOS, Linux and Windows:

```bash
cargo new weather
cd weather
```

**5. Know which files to edit.** Two files in the new `weather` project carry the remaining work. `Cargo.toml` receives the dependencies, including `rmcp`, and `src/main.rs` receives the server code, beginning with the imports and constants at the top.